Who creates the certificates is a three-way choice when you deploy an MCP tunnel for Claude Enterprise on Kubernetes with Helm. To let the stack's setup component create the certificate authority (CA) and server certificate with an Owner's setup token, write `setupTokenSecret: tunnel-setup`. If you make the CA and give it to the setup component, write `caSecret: tunnel-ca`. If you issue the server certificate yourself, write `serverCertSecret: tunnel-tls`. Whichever key you pick goes under `certificates` in `values.yaml`.

```yaml
certificates:
  caSecret: tunnel-ca
```